`managed-agents-2026-04-01` remains the header for the call that attaches a memory store to a session in Claude Managed Agents (beta). A session is a run that references an agent, and the attach operation is a session call, so it follows the header rule for sessions. The separate header `agent-memory-2026-07-22` applies to memory store endpoints, which the Anthropic SDK reaches through `client.beta.memory_stores.*`. On those endpoints, sending both headers returns a 400.